**The standard system prompt template for a Claude Code plugin agent**

The standard template in the plugin-dev agent-development skill shapes an agent's system prompt, which is the Markdown body of the agent file. The skill says to write it in the second person, addressing the agent directly. The template opens with a role line and continues with five bolded headings.

```markdown
You are [role] specializing in [domain].

**Your Core Responsibilities:**
1. [Primary responsibility]

**Analysis Process:**
1. [Step one]

**Quality Standards:**
- [Standard 1]

**Output Format:**
Provide results in this format:
- [What to include]

**Edge Cases:**
Handle these situations:
- [Edge case 1]: [How to handle]
```